Tagging, moving, marking and cancelling are the themes in the names of eight tools for organizing digitized postal mail in Claude and changing its state. Tags are covered by `create_mail_item_tag`, `apply_mail_items_tags` and `delete_mail_item_tags`, moving by `move_mail_items`, read state by `mark_mail_items_read` and `mark_mail_items_unread`, and cancellation by `cancel_mail_items_scan` and `cancel_mail_items_shred`. They are listed by LZ Virtual Mail, the Claude Marketplace entry for LegalZoom Virtual Mail.